**Is there a fixed grace period after replacing an EFS bucket, counted from the moment I change the setting?**

Don't count from your change. Read the deadline from the project's data controls. With Enterprise Frontier Safeguards (EFS), in beta on Google Cloud's Agent Platform, a replaced Cloud Storage bucket moves to `retired_buckets`, and a replaced Cloud KMS key moves to `retired_keys`. That move happens only after EFS stops using the resource for new data, so the entry may be absent when you first look. Once it appears, its `expires_at` value tells you how long to keep the resource. Until that time, the old bucket or key has to keep working in Google Cloud with the access that you granted, because Anthropic still needs it for data already stored.